"I've rewritten this thing six times and I still don't know if it's any good," says Lena, who builds a tenant-enquiry assistant on the Claude API for a property management firm. Each rewrite used better wording, and each left her with the same doubt.

More rewriting will not answer her question, because writing technique belongs to prompt engineering, which concerns how a prompt is crafted. Her question belongs to prompt evaluation, a practice that sets aside how to write the prompt and measures how effective it is through automated testing.

Lena can leave the current wording as it stands and run it through automated tests that measure its results. The measurements tell her how well the prompt works, which six careful readings of her own text could not establish.